Someone reviewing Claude Code for organizational use may want to read about its security model, about server-managed settings, about zero data retention, about how data is used, or about legal and compliance matters. Each of those five topics has a guide of its own. The guides are collected in the references of the Claude Academy page on setting up and governing Claude Code.